**Why a memory handler receives image paths and ranged reads**

A handler serving Claude's memory files may be asked to show a `.png`, `.jpg` or `.jpeg` path, or to return a line range from a long file that was already viewed. Both are expected on the Claude 4 and later models that support the feature. Claude's tool description states that images can be displayed and that text views are truncated for files over 16,000 characters. Those statements describe the `view` command of the Claude API memory tool (`memory_20250818`).